A developer's TypeScript agent handles quick lookups for most of a conversation. When a user asks for a deep review of a tricky migration, she wants Claude to put more work into its responses without restarting anything.

The TypeScript Claude Agent SDK provides `applyFlagSettings()`, which applies settings at runtime in a session started with streaming input. She calls it on `session`, the object that `query()` returned:

```typescript
await session.applyFlagSettings({ effortLevel: "high" });
```

The method takes settings file keys rather than options fields. That is why the key here is `effortLevel`, while the field on the options object is `effort`. Before relying on any other key, she should check the `applyFlagSettings()` reference for the schema and for which keys take effect mid-session. Her code is TypeScript, the language that offers this method.